A finance-tools team has a service account with the `developer` role that powers its expense-categorizing feature. An engineer plans to reuse it for a new script that manages the organization's API keys, simply by writing a rule with broader permissions.

The plan does not work under Workload Identity Federation, where a federation rule names a target service account and sets the `oauth_scope` of tokens minted from an identity provider's JWT. The account's `organization_role`, either `developer` or `admin`, determines which scopes a rule can grant.

Managing API keys is part of the Admin API, reached through the `org:admin` scope. A rule that grants `org:admin` must target a service account with `organization_role=admin`. The engineer therefore points the new rule at an `admin` service account and leaves the `developer` account serving the expense feature.